A crossword-hint service runs in a Kubernetes pod beside a small program that fetches its Idira token. The developer must type the workload's name into Claude Platform and wonders whose name counts: the app's or the fetcher's.

The fetcher's counts. That program is spiffe-helper, which obtains a JWT-SVID (a short-lived JWT carrying a SPIFFE ID) from the Idira Secure Workload Access (SWA) Agent. SWA identifies spiffe-helper itself, so the SPIFFE ID for the Workload Identity Federation rule is filled in with the values for where spiffe-helper runs.

On Kubernetes, those values are the pod's namespace and its Kubernetes service account, placed in the node group's default template:

```text
spiffe://<trust-domain>/<node-group>/ns/<namespace>/sa/<service-account>
```

A completed ID looks like `spiffe://prod.example.com/k8s-nodegroup/ns/my-namespace/sa/my-service-account`. IDs built from a custom template, or containing a pod or container name, are special cases to review before the standard setup.